A CTO's first attempt at an AI feature disappointed her testers. Before the second attempt, she wants to hear from other builders about their early misses as well as their wins.

In Anthropic's webinar "Building Products on Claude Opus 4.7," Solve Intelligence and Blitzy share lessons learned from building on Claude. Anthropic lists this part as "Honest lessons learned." The two teams discuss what makes the model capable for their use cases, what surprised them, what didn't work at first, and the design decisions that made the biggest difference.

The lessons come from practitioners who use Claude in production: Sanj Ahilan, co-founder and Chief Research Officer at Solve Intelligence, and Sid Pardeshi, co-founder and CTO at Blitzy. The CTO can watch the session on demand on claude.com and compare their early problems and decisions with her own plan.